# Design note: what a managed `cleanupPeriodDays` changes in Claude Code

Claude Code's retention sweep deletes session data older than `cleanupPeriodDays`. An administrator can supply that key through managed settings, which outrank user and project settings files:

```json
{
  "cleanupPeriodDays": 14
}
```

The effect differs by the kind of data.

**The sweep itself.** With a managed value in place, Claude Code sweeps at that value even if a lower-priority settings file contains errors.

**Claude Desktop Code tab.** Transcripts from sessions started or last continued there normally stay regardless of age, unless `desktopSessionCleanupPeriodDays` (subject to a version requirement) sets a limit. A managed `cleanupPeriodDays` in effect overrides this: Claude Code disregards any limit and deletes them after `cleanupPeriodDays`. The same happens when the HIPAA configuration applies to the sessions.

**Cowork.** Once a local Cowork session is closed, Claude Code leaves its transcripts alone at any age. Claude Desktop can still delete them, under the HIPAA configuration for instance. During an open session, Claude Code can remove transcripts that the session has stopped using, such as when the managed value is in effect there.

**Scratchpad.** This per-session directory for Claude's temporary files is deleted when the sweep deletes the session's transcript. `claude purge` leaves the temp directory untouched, and the operating system may clear it sooner, such as on restart. Users should ask Claude to move anything valuable into the project.

**Prompt history.** `~/.claude/history.jsonl` records typed prompts with timestamp and project path for up-arrow recall, `Ctrl+R` search and `!` shell-command completion. It stays until the user deletes it. The exception is the HIPAA configuration: when it applies, each sweep trims entries older than `cleanupPeriodDays`.